An in-house lawyer at an orthopedic device maker is charting a competitor's bone anchor against her company's patent. The competitor also sells a separate part that hospitals fit themselves, and she wonders whether the chart will tell her who else might be liable and whether the copying looks deliberate.

The `/claim-chart` skill in the litigation-legal plugin of Anthropic's claude-for-legal repository handles these questions in Step 5, which applies only in infringement mode:

```
/claim-chart --patent --infringement
```

Its instruction to Claude is "Flag, don't opine." Four issues get flagged: induced infringement under §271(b), contributory infringement under §271(c) (a component especially made for infringing use), divided or joint infringement under §271(a), and willfulness. She can therefore expect these issues to be marked for her attention without a conclusion on any of them. The plugin treats every output as a draft for attorney review, and the lawyer decides.